**Can an existing admin credential read the compliance directory?**

No. A team that already holds an Admin API key, recognizable by its `sk-ant-admin01-...` form, gets 403 Forbidden if it sends that key to the Claude Compliance API's directory or settings endpoints. The fix is to provision a separate credential in claude.ai. Parent organizations enrolled in Centralized Management create it at admin.claude.com. That credential is a Compliance Access Key, with the form `sk-ant-api01-...`, and no other type works there.